# Flowchart and checklist: two views of the Zoom plugin's Android lifecycle

The Zoom plugin for Claude, kept under `partner-built` in Anthropic's `knowledge-work-plugins` GitHub repository, describes the Android lifecycle of the Zoom Video SDK twice on one page of its Video SDK skill. The Android Lifecycle Workflow page gives an eight-stage flowchart and then a six-step operational sequence.

| Flowchart stage | Matching operational step |
|---|---|
| Fetch token from backend | 1 |
| Initialize Video SDK | 2 |
| Join session | 3 |
| Bind event listeners | No separate step; step 2 registers core listeners |
| Start local media | 4 |
| Handle remote user/media events | 5 |
| Leave session | 6 |
| Cleanup listeners and media | 6 |

Listeners are placed differently in the two views. The flowchart binds event listeners as its fourth stage, after the join. The operational sequence has the app register core listeners in step 2, together with SDK initialization, which falls after the token is obtained and before the session is joined.

For remote participants, the sequence is the more specific of the two. Where the flowchart only says to handle remote user/media events, step 5 states the action and its trigger: the app renders remote users when events indicate media state changes.

The ending also differs in shape. Leaving and cleanup are two stages in the flowchart, while the sequence folds them into one step and adds a second case. Step 6 reads "On leave/disconnect, unsubscribe listeners and release resources." A disconnect thus calls for the same unsubscribing and releasing as a leave does.